A wedding-speech drafting app has two audiences for the same reply. The best man wants to watch the toast appear word by word, and the backend wants a finished record with token usage once the draft is done. The developer's first version called Claude twice, once streaming for display and once again for storage.

One streaming call in the Claude API's TypeScript SDK covers both needs. `stream.on("text", ...)` hands over each delta string, meaning the newly generated fragment, as it arrives. `finalMessage()` then returns the complete `Anthropic.Message` object for that same stream.

```typescript
const stream = client.messages.stream({
  model: "claude-opus-5-6",
  max_tokens: 64000,
  messages: [{ role: "user", content: "Draft a two-minute toast for my brother" }],
});

stream.on("text", (delta) => process.stdout.write(delta));

const finalMessage = await stream.finalMessage();
console.log(`Tokens used: ${finalMessage.usage.output_tokens}`);
```

The listener drives the live view, and the awaited message is what the app stores.